**Giving a whole channel access to a service**

Suppose the members of a Slack channel all want `@Claude` to work with an external service that it can't currently reach. The request goes to an admin, and the result takes effect across all of the channel's sessions. What the admin adds in Claude Tag is a connection, the channel-level setting that carries the credentials for that service.